The Claude Console displays the full value of a new Developer API key a single time. Copy the key at that moment and keep it somewhere safe, such as a secrets manager, since it is the secret your code uses to call the Claude API. If you lose the key, the fix is to create a new one.